Marek is building an internal dashboard that shows how often Anthropic has republished a list his platform relies on. The table always stops at 20 rows, even though he believes there are more releases.

Twenty is the default. On the Claude API's beta List Eligibility Lists endpoint, `GET /v1/user_profiles/eligibility_lists`, the optional `limit` query parameter caps how many eligibility list versions one response contains. It accepts values from 1 to 1000, and leaving it out gives 20. To fill his table with fewer requests, Marek raises it:

```bash
curl -G https://api.anthropic.com/v1/user_profiles/eligibility_lists \
    -H 'anthropic-version: 2026-10-21' \
    -H 'anthropic-beta: platform-efs-attestation-2026-11-05' \
    -H "Authorization: Bearer $ANTHROPIC_API_KEY" \
    -d 'policy=efs_edc_20261119' \
    -d 'limit=1000'
```

Anything beyond the limit is reached through the `next_page` cursor. Calls work only for platforms that Anthropic has approved for this endpoint.